AWS provides five managed IAM policies for Claude Platform on AWS: `AnthropicFullAccess`, `AnthropicReadOnlyAccess`, `AnthropicInferenceAccess`, `AnthropicLimitedAccess`, and `AnthropicSelfHostedEnvironmentAccess`. Each one applies to `Resource: "*"`. `AnthropicFullAccess` grants `aws-external-anthropic:*`, which is every action under the service's IAM prefix. `AnthropicReadOnlyAccess` grants the `Get*` and `List*` wildcards plus `CallWithBearerToken`, the action a principal needs in order to authenticate with an API key.